**Where's the list of sites I've OK'd for Claude's browser?**

It is in the browser panel itself. In Claude Desktop, open the built-in browser panel's **⋮** menu and select **Manage allowed sites** to review the sites you've allowed.

The list matters when the permission setting in the message box is on Manual. In that mode, Claude asks before acting on a site for the first time, unless you've already allowed the site. The same **⋮** menu also holds **Import cookies** and **Clear browsing data**, which deal with your logins.